Eager to launch a new plan, an engineer at an agent-building studio has begun sorting customers into a "qualifies" column and a "doesn't" column. The plan offers zero data retention (ZDR) to customers who use Claude through the studio, and nobody has looked at the terms yet.

The engineer has started in the middle. On Claude Platform this work is part of setting up user profiles, which let Anthropic tell apart the traffic of each end customer, meaning each customer who uses Claude through your product. If you offer end customers ZDR in promptable offerings on certain Claude models, accepting terms that cover their traffic comes first. After that, you check which end customers are eligible and split your traffic into workspaces. The studio can begin this sequence before it finishes creating profiles and checking that requests carry their IDs.